Chat and Cowork unified is the name that Enterprise admin settings give to the new unified Claude experience, which joins chat and Cowork in a single conversation on web, desktop, and mobile. Its pricing stays usage-based. The spend controls that an organization already has apply to it as well. Spend limits can be set at three levels: for the whole organization, for a group, and for an individual member.